A backend engineer has one agent doing research, writing and review in a single long conversation. The research notes crowd out everything else, and she also needs certain checks to happen every time without scripting the whole process.

AirOps, which builds content agents for marketing teams, handles both issues with Claude Agent SDK features. Sub-agents take on specific subtasks, such as research, drafting and evaluation, and each works in its own isolated context window. Hooks let AirOps insert determinism and validation at chosen points in a workflow while the agent behaves autonomously everywhere else. CEO Alex Halliday stressed the first technique in Anthropic's case study: "Sub-agents are a must-have for managing the context window." He added, "Context management has been the single biggest thing that improved our quality."